# Profile: How Claude Haiku 5.5 Differs From the Rest of the Latest Lineup

Claude Haiku 5.5 (`claude-haiku-5-5`) is the exception in several comparisons with Claude Fable 5.2, Claude Opus 5.6 and Claude Sonnet 5.6.

**Speed and price.** It holds the Fastest latency rating and the lowest price, from $0.10 per million input tokens and from $0.50 per million output tokens. Its intended work is high-volume and latency-sensitive, such as classifying, extracting and routing. The rating only ranks it against the current lineup. Measured latency shifts with the length of the prompt, the length of the output and the thinking effort.

**Thinking.** All four models use adaptive thinking, in which the model sets its own amount of reasoning under the guidance of the effort parameter. The other three have it always on, and Haiku 5.5 carries no such label. Unless effort is set explicitly, the Claude API applies `medium` to Haiku 5.5, Opus 5.6 and Sonnet 5.6, and `high` to Fable 5.2.

**Cache reads.** Reading from the prompt cache costs Haiku 5.5 the general rate, 10% of the base input price. Reduced rates go to other models: 5% for Opus 5.6, Opus 5.5, Sonnet 5.6 and Sonnet 5.5, and 2.5% for Fable 5.2 and Fable 5.1. Batch API requests are 50% off base prices.

**Long batch output.** Haiku 5.5 is the only one of the four that supports up to 300k output tokens on the Message Batches API. The feature is a beta that needs the `output-300k-2026-03-24` header. The other supported models are Opus 4.6, Opus 4.7, Opus 4.8, Opus 5, Opus 5.5, Sonnet 4.6, Sonnet 5 and Sonnet 5.5.